**Which call fetches the contents of one Skill version, and will it survive our move to Foundry?** *We're porting a Claude integration to Microsoft Foundry next quarter.*

The call is the Agent Skills version download endpoint:

```
GET /v1/skills/{skill_id}/versions/{version}/content
```

It will not carry over, because Microsoft Foundry does not support that endpoint. Any step in your integration that downloads a skill version has to be reconsidered before the port. Check the deployment type too: Foundry offers Agent Skills only on Hosted on Anthropic deployments. On those deployments the Skills feature has stable status, with the version download endpoint as the stated exception.